**My app only needs captions in the language people are speaking. I assume I can skip the translation setup in the Zoom Video SDK for Web, right?**

Yes, you can skip it. Translation is an optional part of live transcription in the Zoom Video SDK for Web, and an app calls `setTranslationLanguage()` only if it needs translation. The Zoom plugin's live transcription guide, in Anthropic's knowledge-work-plugins repository, puts it as "Translation is optional".

Should you want translated captions later, pass a value of the `LiveTranscriptionLanguage` enum to that method on the transcription client. Calling it with no argument disables translation.

```javascript
import { LiveTranscriptionLanguage } from '@zoom/videosdk';

const transcriptionClient = client.getLiveTranscriptionClient();

// Translate transcriptions to another language
await transcriptionClient.setTranslationLanguage(
  LiveTranscriptionLanguage.Spanish
);

// Disable translation
await transcriptionClient.setTranslationLanguage(); // No argument
```